"Does this finding look right to you?" is the prompt a payroll-calculator developer gives a reviewing agent, along with a pasted result and nothing else. That reviewer has only the result's own words to go on and no rule for doubtful cases.

The verifier design in Anthropic's orchestration mode example (Claude API, Python SDK, `claude-opus-5-6`) closes both gaps. A verifier is a second-wave subagent assigned to attack one first-wave result. It is told to re-derive the claims itself with the bash tool instead of trusting the result, and uncertainty defaults to a refuted verdict. The verifier prompt opens like this:

```python
"Adversarially verify the subagent result below: try to REFUTE it. Re-derive the "
"claims yourself with bash rather than trusting the result, and look for evidence "
"that contradicts them. Default to refuted if uncertain."
```

It then asks for a `report_findings` call whose summary reads `refuted: <why>` or `confirmed: <why>`, citing the file:line or command output that decided it.